`duration_ms` is a field in the input that Claude Code passes to `PostToolUse` and `PostToolUseFailure` hooks. It has been included since version 2.1.119. The value is the tool's execution time, and it excludes two things: time spent on permission prompts and time spent in PreToolUse hooks. Both hook types receive the field.